A communications lead at a regional credit union has to produce visual material for dozens of branch announcements a year. He knows what each message should say, but making it look finished takes most of his week, and he asks what kind of tool could start from a plain description.

Gamma's Claude Marketplace listing describes Gamma as an AI content creation platform for visual communication at scale. The workflow it sets out is short. The user describes what they want to communicate, and Gamma's proprietary AI storytelling engine, the part of Gamma that generates the content, creates the piece. The listing says the result looks professionally designed, on brand and ready to share. For the communications lead, that means typing out the point of a branch announcement and letting Gamma's engine produce the visual version. The quality claims belong to Gamma's listing.